Longer answers reliably win with an uncontrolled LLM judge (a model used to grade eval outputs), including when the added words contribute nothing. An eval can counter this by normalising outputs for length, or by writing into the judge's rubric that length alone earns no reward. The claim and both controls come from the audit checklist of the eval-audit-and-sweep skill, part of Anthropic's "Picking the Right Model" workshop materials, which names the effect verbosity bias.